**XML category definitions in "Classification with Claude"**

The Claude Cookbook guide "Classification with Claude" (published May 19, 2024) builds an insurance support ticket classifier in Python and writes its 10 category definitions as XML. A `<category>` element wraps each definition. Inside it, `<label>` holds the category name and `<content>` describes the kinds of tickets that belong there. The guide uses XML because it makes the information easier for Claude to interpret.

```xml
<category>
<label>Billing Inquiries</label>
<content> Questions about invoices, charges, fees, and premiums Requests for clarification on billing statements Inquiries about payment methods and due dates
</content>
</category>
```